**Saving by choice, recalling automatically**

Agent memory involves two jobs with different triggers. Picking what is worth saving can be left to the model, so in the Claude Agent SDK for Python it fits a tool, which the model calls when it chooses. Loading saved memories should happen in every new conversation regardless, so it fits a hook, which the SDK fires without the model's involvement. Anthropic's Agent SDK workshop pairs the two this way in its Stage 3 memory system.